Tomás, a board treasurer at a housing nonprofit, has been jotting notes about a slow reimbursement process on a legal pad. He suspects his notes skip whole topics and wonders what a thorough assessment would cover.

He can ask Claude in Claude.ai for a workflow improvement planning artifact, a fill-in form that walks him through the process. In the Claude Academy workflow improvement planner example, Claude built a multi-step form named the Nonprofit Workflow Improvement Assessment, which had 10 sections:

1. Identification
2. Current state
3. Challenges
4. Inputs/outputs
5. Constraints
6. Technical details
7. Decision points
8. Metrics
9. Additional context
10. Review

That list describes one example result. It gives Tomás a picture of what such a form can cover, including areas his legal pad never reached, such as decision points and metrics.